**We built on first-party Claude Managed Agents and want to move to Claude Platform on AWS. What carries over and what changes?**

The feature list carries over. Claude Platform on AWS, the Anthropic-operated platform that you reach through your AWS account, offers Claude Managed Agents with agents, environments, sessions, scheduled deployments, credential vaults, memory stores, webhooks, multiagent orchestration and self-hosted sandboxes.

Three behaviors differ from the first-party service. A session that runs autonomously needs reauthentication after 6 hours without user events. Sessions on self-hosted environments can't attach memory stores. Workers on self-hosted environments authenticate with AWS IAM (SigV4) or an API key generated in the AWS Console, and environment keys don't work for them. Check your design against those three points before you migrate.